Blocks that look useless in a Claude Opus 5.6 response still belong in the next request. A tool loop that filters out content with no text, or that regroups an assistant message's blocks by type, breaks the rule that each thinking block returns to its original place. That rule covers empty `thinking` blocks and also those carrying text written between tool calls, which are known as progress updates. Echoing the assistant message exactly as received meets the requirement.